A language-tutoring app logs each reply that an agent sends in a Claude Managed Agents (beta) session. The Java code identifies those replies with `message.type()`, and that method is absent from Java SDK v3, the release for Claude API version `2026-10-21`.

Required fields with a single possible value have no enum in v3. For such a `type` field, `type()` is gone and `_type()` returns a `com.anthropic.core.JsonValue`, so the check compares JSON values:

```java
// Before
if (message.type().equals(BetaManagedAgentsAgentMessageEvent.Type.AGENT_MESSAGE)) {}

// After
if (message._type().equals(JsonValue.from("agent.message"))) {}
```

Elsewhere the app handles a union, an object that holds one of several variants. That code needs no edit. The union's `is*()` and `as*()` methods and its visitor are unchanged in v3, and they remain the way to tell variants apart.